Nimbus Land is a plugin listed in the Claude marketplace. It lets a user take something built in Claude, deploy it to the web, and then run it. The hosting is located in Canada, and the plugin covers logs, errors and builds for the deployed app. Its listing describes it this way: "Deploy what you build in Claude to the web, then run it: hosting in Canada with logs, errors and builds."